Oluwaseun wants Claude to manage an ongoing migration that touches two codebases. One lives on github.com, where his account can only read. The other is on his company's GitLab.

Neither is ready for a Claude Code project, the feature (public beta on Pro, Max, Ultra, Team, and Enterprise plans) in which Claude coordinates tasks across parallel worker sessions. A project that works on code has three GitHub prerequisites:

* The code is on github.com, not GitHub Enterprise Server, GitLab, or Bitbucket.
* The connected GitHub account has push access to the repository.
* The Claude GitHub App is installed on that repository.

For the github.com repository, Oluwaseun needs push access and the app installed. The GitLab codebase doesn't qualify where it is. These requirements apply only when the project will work on code.